Roughly 500,000 lines of code is the size of the Java codebase that Claude Code upgrades from Java 8 to 17 in one of Anthropic's live demonstrations. A COBOL-to-Java migration is shown as well. Both examples belong to the set of demos that Anthropic's Applied AI and Claude Code teams give in the on-demand webinar "Modernizing Legacy Code with Claude Code."